Kenji is the only programmer at a bicycle repair shop, where he maintains the inventory app. Nobody else can read his changes, and he worries about pushing an obvious bug.

The "Review code" button in Claude Code on desktop, which Anthropic introduced on February 20, 2026, gives him a second set of eyes. Once his changes look right, he presses it, and Claude examines his local diffs, meaning the differences between his edited files and the earlier version on his own computer. Claude leaves comments directly in the desktop diff view, highlighting bugs, making suggestions and spotting potential issues inline. The review happens before anything leaves his machine, so obvious issues can be caught before a push. Kenji can then ask Claude to address the inline comments and make the changes.